**Q: Go SDK, dreams: how do I fetch one vs. get all of them? Return types?**

The Anthropic Go SDK offers two beta read methods for dreams, the resource at /v1/dreams. When you have an ID, `client.Beta.Dreams.Get` calls GET /v1/dreams/{dream_id} and gives back `*anthropic.BetaDream`. To list dreams, `client.Beta.Dreams.List` calls GET /v1/dreams and gives back `*pagination.PageCursor[anthropic.BetaDream]`, a pagination type rather than a plain slice.

```go
var query anthropic.BetaDreamGetParams
dream, err := client.Beta.Dreams.Get(ctx, dreamID, query)

var params anthropic.BetaDreamListParams
page, err := client.Beta.Dreams.List(ctx, params)
```

`Get` needs the context, the `dreamID` string and `BetaDreamGetParams`. `List` has no ID argument and takes only the context and `BetaDreamListParams`. Each also returns an error.